The coordinator of a university research lab would like a roster of everyone in the lab's Anthropic organization, showing who each person is and when they joined. She asks the graduate student who maintains the lab's Terraform files what details are available.

He points to `anthropic_organization_users`, a data source (a read-only lookup) in the Anthropic Terraform provider, which is in public beta. It returns users in a list called `items`, and each entry has five read-only String attributes:

- `added_at`: an RFC 3339 datetime string indicating when the user joined the organization.
- `email`: the user's email.
- `id`: the user's ID.
- `name`: the user's name.
- `role`: the user's organization role.

For the roster he takes `name` and `email` to identify each person and `added_at` for the join date. All five attributes are strings, including `added_at`, and none can be set in configuration.